**Q: Backgrounds: what does Anthropic tell Claude to do with them?**

Create atmosphere and depth rather than fall back on a solid color. That instruction is part of `<frontend_aesthetics>`, the general-purpose design prompt that Anthropic shared on November 12, 2025 in "Improving frontend design through Skills." Three techniques are offered: layering CSS gradients, using geometric patterns, or adding contextual effects that match the overall aesthetic of the interface. The prompt words it this way:

```
- Backgrounds: Create atmosphere and depth rather than defaulting to solid colors. Layer CSS gradients, use geometric patterns, or add contextual effects that match the overall aesthetic.
```